A graduate student is writing the README for her lab's report generator. She wants to name, next to each Python package the tool imports for reading, rendering and building documents, the terms it is released under.

The license list at the end of the PDF skill's advanced reference, skills/pdf/REFERENCE.md in Anthropic's anthropics/skills repository, gives her four answers. According to that list, pypdf is under the BSD License, and so is reportlab. pdfplumber is under the MIT License. pypdfium2, the Python binding for PDFium (Chromium's PDF library), is listed under the Apache/BSD License.

Her README can therefore put BSD beside pypdf, which merges her files, and beside reportlab, which builds her tables. MIT goes beside pdfplumber, used for structured data, and Apache/BSD beside pypdfium2, which renders pages to images.